**Teammates and forks from the Agent tool**

Besides ordinary subagents, Claude Code's `Agent` tool can launch two other kinds of worker, each under a condition. With agent teams enabled, a call that carries a `name` can start a teammate, which reports back through team messages and does not return a result. Wherever fork mode is on, the tool can start a forked subagent, which inherits the full parent conversation instead of starting fresh.